**`api_error_status: 529` on result messages**

`api_error_status: 529` appears on result messages for repeated 529 overload failures in the Claude Agent SDK for TypeScript. Version 0.3.223 added it so that SDK consumers could detect overload terminations structurally instead of matching message text. Given a result message in the variable `result`, the check is a field comparison:

```ts
if (result.api_error_status === 529) {
  // terminated by repeated overload failures
}
```